Kwame's Etsy shop carries dozens of illustrated greeting cards. Reworking each card's wording one at a time would take many evenings, yet he won't let bulk edits go live unseen.

The optimize-many-listings skill suits his case. It belongs to SEO Optimize Listing for Etsy, a plugin in the Claude marketplace, and it improves the titles, tags and descriptions of many Etsy listings in one go. A preview and an approval step come before the changes go to Etsy, so Kwame sees the new wording first and decides whether it goes through.

The skill is meant for when a seller wants to optimize several listings, a shop section or the whole shop. With the plugin added to Claude, Kwame could start by asking it to optimize his birthday card section, review the preview, and ask for the rest of the shop afterwards.